# Troubleshooting: Beta Type Errors After Upgrading the Anthropic Java SDK

**Symptom: `ClassCastException` from a library that reads `stopDetails()`.**
Anthropic Java SDK 3.27.0 (2026-12-22) changed `stopDetails()` on beta messages to return `BetaStopDetails`, a union (a value that is one of several types). A library compiled against an earlier SDK version can throw this exception when it reads the method's result. Rebuild the library against the new version, and check the type before touching refusal fields. The category of a refusal is read this way:

```java
message.stopDetails().flatMap(BetaStopDetails::refusal).flatMap(BetaRefusalStopDetails::category)
```

**Symptom: code that treats every MCP tool result item as text misbehaves.**
Version 3.25.0 (2026-12-18) added images in tool results from MCP (Model Context Protocol). In the beta types, each item of `mcp_tool_result` content became either a text block or an image block. Check the type of every item. The header to send is `mcp-client-2026-11-21`, which takes the place of earlier MCP beta headers.

**Symptom: beta plugin error types are no longer where they were.**
Version 3.22.0 (2026-12-14) dropped the Beta prefix from the error and details types for six errors and moved them out of the beta namespace:

- `plugin_name_taken`
- `registration_pending`
- `scan_failed`
- `scan_pending`
- `skill_name_taken`
- `unsupported_charset`

Update the imports and type names to match.

**Symptom: a nested plugin type or a target variant is missing.**
The same 3.22.0 release replaced plugin types that had been nested under each use with shared named types. It also removed the `organization_member` variant from the target of a plugin's installation setting, so beta code that handles that variant needs to drop it.